A switch that won't turn on in the Inference hooks settings (Claude Enterprise) may be waiting on another one. If tool call checking shows as off and is locked, prompt checking is disabled: turn on **Check prompts and tool calls** to make **Validate tool calls** changeable again. If you can't have whole files sent to your AI security server, the beta file checks are probably off, since **Check files** must be on before **Send file content** can be enabled.